The dpa-review skill (privacy-legal plugin, Anthropic's claude-for-legal repository) sorts citations from model knowledge into three tiers. `[settled]` marks stable, well-known references such as GDPR Art. 28, Art. 33's 72-hour breach notice and SCC Decision 2021/914; these are still verified before filing, at lower priority. `[verify]` covers implementing regulations, regulator guidance, case holdings, adequacy decisions, SCC modules and versions, UK Addendum / IDTA status, thresholds and effective dates. `[verify-pinpoint]` covers subsection letters, clause and paragraph numbers and volume/page references, which carry the highest fabrication risk and should always be verified against a primary source.